A colon in an MCP server's name is enough to cause a 400 error on Claude Sonnet 5.6: `localhost:8080` fails for this reason, although Claude Sonnet 5.5 takes it. When migrating, a developer can leave a name alone if it's short and contains only ASCII letters, digits, underscores, and hyphens. Names outside that pattern should be tried against the Claude API, and a rejected one calls for renaming the server. The rule concerns requests that use the MCP connector.